# Field reference: `.claude-plugin/marketplace.json` in claude-plugins-official

The file `.claude-plugin/marketplace.json` in the GitHub repository anthropics/claude-plugins-official holds entries for the `claude-plugins-official` marketplace used by Claude Code. For third-party plugins the file is being phased out, and it will be reduced over time to Anthropic's own plugins.

**Entry fields.** The repository README's template for a skill-bundle plugin, an entry that lists skills directly, has eight fields: `name`, `description`, `author`, `category`, `source`, `strict`, `skills` and `homepage`.

**`name`** is an immutable slug and must stay fixed after publication. Because users have the plugin installed under it, a rename breaks their install with a `plugin-not-found` error.

**`displayName`** is the field to set or update when only the label shown in the UI should change.

**`source`** is an object. In the template it contains `"source": "git-subdir"` along with `url`, `path`, `ref` and `sha`.

**`skills`** is an array of paths, each relative to `source.path` and each pointing at a directory that contains a `SKILL.md`. The paths may descend more than one level. This array, for example, picks a curated subset from multiple library subdirectories:

```json
["./libA/skill-1", "./libB/skill-2"]
```

**`renames`** is a map at the top level of the file, meant for renames that are genuinely unavoidable:

```json
"renames": {
  "old-name": "new-name"
}
```

Claude Code's plugin loader reads the map and transparently rewrites the old slug to the new one the next time a user syncs, which lets existing installs migrate automatically.